# Worked example: Claude Opus 5, then Claude Fable 5.1, then Claude Opus 5.5

This example follows the `thinking` blocks of one Claude API conversation across three models. Two checks apply to each replayed block. The model check asks whether the current model reads blocks from the producing model, and the prefix check asks whether the conversation before the block is unchanged.

**Turn 1, Claude Opus 5.** The response includes block A, which the client stores in `messages`.

**An edit before the upgrade.** The developer shortens the first user message, which sits before block A.

**Turn 2, Claude Fable 5.1.** Block A remains valid despite the edit. It came from an older model and carries no conversation record that Claude Fable 5.1 could compare. The response adds block B. From here on, edits matter: a conversation migrated from Claude Opus 5 can break only on turns that Claude Fable 5.1 produces, and B is the first such block.

**Turn 3, Claude Opus 5.5, with no further edit.** Claude Opus 5.5 reads thinking from Claude Opus 5, from earlier Opus, Sonnet and Haiku models, and from Claude Sonnet 5.5 and Claude Haiku 5.5, on every platform offering both models. It reads nothing from Claude Fable or Claude Mythos models. Block A passes the model check and block B fails it, so this step is a downgrade, and B is dropped as `model_binding_mismatch`.

**What the downgrade costs.** The request returns 200 and the model answers without B's reasoning. The API leaves B out of this call only and does not charge for its tokens. It never modifies the client's `messages` array, so B is still stored afterwards. Routing turn 3 to Claude Opus 5 or Claude Fable 5 would have dropped B in the same way.